`inference.model_id_overrides` corrects the ID that a self-hosted Claude Managed Agents server sends when your cloud account has the model under a different one. Uncomment its lines in the provider's sample settings and map the Claude API ID to the account's ID, as here for Claude Models on Google Cloud (Google managed):

```yaml
inference:
  provider: vertex
  region: us-east5
  project_id: my-project
  model_id_overrides:
    claude-haiku-4-5: claude-haiku-4-5@20251001
```

Both IDs must name the same model, because each request is built for the model that the agent names.